Four pitfalls are called out for anyone configuring the Slack × Claude Managed Agents bridge from anthropics/claude-quickstarts: scope vs event-subscription, `xoxb` vs `xapp`, workspace-scoped webhooks, and retrieve-then-filter. A user who asks Claude to set up or debug the bridge is guided past them one step at a time, because the project's CLAUDE.md tells Claude to work from an ordered checklist and a debugging table. The pitfalls, the checklist and the table are all kept in one file, `skill.md`.